A developer at a recruiting agency wants his agent to ask an MCP server, every so often, whether new mail has arrived from one domain. He also wants to skip anything stale and keep batches small.

That request is `events/poll`, from the MCP Events extension defined in SEP-3415 (Final, created 2026-10-05). Its parameters look like this:

```json
{
  "name": "email.received",
  "arguments": {"from": "*@anthropic.com", "redact_pii": true},
  "cursor": null,
  "maxAgeMs": 300000,
  "maxEvents": 50
}
```

`name` selects the event type, and `arguments` holds the subscription parameters described by that type's `inputSchema`. `cursor` is the position to resume from, where `null` means start from now. His two extra wishes match the two optional fields: `maxAgeMs` tells the server not to replay events older than that many milliseconds, and `maxEvents` caps how many events come back in one response.